A deputy general counsel at a construction supplier has just talked through his positions on caps, indemnities and renewals for the first time. A new colleague starts next month, and he would like something readable to hand over.

The cold-start-interview skill of the commercial-legal plugin, in Anthropic's claude-for-legal repository, makes that offer at the end of Part 2, the playbook part of its setup interview, if the user didn't upload a playbook. The wording is: "Want me to write this up as a standalone playbook document you can share and maintain? Same content I just captured for your practice profile, but formatted as a team-facing doc you can circulate or hand to a new hire."

The practice profile is the plugin's own configuration file. The standalone document carries the same positions, formatted for his team to read.